A reference document can be identical in a thousand Claude Messages API requests and still never be read from the prompt cache. Stability alone creates no entry. The cache is written only where a request sets a `cache_control` breakpoint, so a position that no earlier request marked holds nothing to find. The backward search behind a breakpoint, known as the lookback, does not detect unchanged content and cache it; it only locates entries that previous requests have already written.